A storage bill still lists an Amazon S3 bucket from a retired hotel-housekeeping assistant. The developer is about to cut Anthropic off and assumes the contents will disappear with the access.

They won't. For customer-owned storage under Enterprise Frontier Safeguards (EFS, in beta on Claude Platform), Anthropic's access is removed by removing the bucket's IAM roles, using whichever tool created them: CloudFormation, Terraform or the team's own tooling. This is the last step, taken after the bucket is detached from every workspace and its External Storage (Anthropic's record of the bucket) is deleted.

Two kinds of content then behave differently. Sealed Safety Data remains in the bucket until the team deletes it. Transcripts and Safety Cases, if the bucket holds them, continue to expire under the bucket's lifecycle rules until someone changes those rules.